**Q: Video area is just black in my Zoom Video SDK Windows app. Where do I start?**

The troubleshooting guide in the Zoom plugin for Claude names three causes: the camera wasn't started, the HWND (window handle) is wrong, or the subscription failed silently. Each has a matching fix. Start your camera, verify that the window handle is valid and visible, and compare the return value of `subscribeWithView` with `ZoomVideoSDKErrors_Success`:

```cpp
// 1. Start your camera
sdk->getVideoHelper()->startVideo();

// 2. Verify HWND is valid and visible
HWND hwnd = CreateWindow(...);
ShowWindow(hwnd, SW_SHOW);

// 3. Check subscribe return value
ZoomVideoSDKErrors err = canvas->subscribeWithView(hwnd, ...);
if (err != ZoomVideoSDKErrors_Success) {
    std::cout << "Subscribe failed: " << err << std::endl;
}
```